**Reviewing a refresh service built on the sample**

Four questions show whether a team finished the work that Anthropic's full Linked billing refresh sample (Claude Platform OAuth beta) hands over. Does one lock cover every replica, given that the built-in one doesn't? Does something wait and resend when a `429` or `503` refusal surfaces as an error? After a lost refresh, do all replicas pause the other customers? Do the storage functions reach a real secret store? In Python those are `load_tokens()` and this one:

```python
def save_tokens(connection_id: str, tokens: ConnectionTokens) -> None:
```

C# names them `LoadTokens()` and `SaveTokens()`; TypeScript, Go, Java and PHP, `loadTokens()` and `saveTokens()`.